An e-learning company has agreed custom terms with Anthropic for its quiz-authoring product, and the platform engineer wonders how those terms get attached to the AWS account. On Claude Platform on AWS, the mechanism is a private offer, and it surfaces during sign-up. The engineer signs up on the **Claude Platform on AWS** service page in the AWS Console. The AWS Console then looks up any private offer associated with the account and prompts the engineer to accept it in AWS Marketplace. Questions about what the offer contains go to the company's Anthropic account representative, who is the contact for private offer terms. Acceptance should come before the quiz product sends traffic, because discounts cannot be applied retroactively to usage incurred before the offer is accepted.